**Q: I listed the memories in my Managed Agents memory store. How do I get the actual text of one of them?**

Retrieve it by ID. In Claude Managed Agents (memory stores are in beta), a memory store holds information that persists across agent sessions, and each memory in it can be fetched individually. Fetching one returns its full content. With the Python SDK:

```python
retrieved = client.beta.memory_stores.memories.retrieve(
    mem.id,
    memory_store_id=store.id,
)
print(retrieved.content)
```

The underlying HTTP call is `GET /v1/memory_stores/{memory_store_id}/memories/{memory_id}`. Whatever edits the memory has been through, this call gives you its latest version. Earlier states are reached through the separate memory version endpoints, which serve the retained history.